**Q: Do plain `GET` calls to the Claude Tag API need `content-type`? What's the minimum header set in cURL?**

A request without a JSON body doesn't need `content-type`. Three headers go on every cURL request to the Claude Tag API (beta, Claude Enterprise organizations only):

```
-H "x-api-key: $ANTHROPIC_API_KEY"
-H "anthropic-version: 2026-10-21"
-H "anthropic-beta: experimental-claude-tag-2026-10-21"
```

A fourth is added only when the request carries a JSON body:

```
-H "content-type: application/json"
```

The `x-api-key` value is your Enterprise Admin API key. Anthropic's samples take it from the `ANTHROPIC_API_KEY` environment variable, as the lines above do. Keep the `anthropic-beta` line even on simple reads, because leaving it off makes every request return `404`.